Leila writes training material for her company's support staff. She is preparing a one-page handout on an AI agent that operates a Mac, and she needs the exact names of the actions it has available so that the handout matches what staff will see.

The agent relies on MacOS-MCP, an open-source MCP server listed in the Claude marketplace, which provides eleven tools. Their names are App, Shell, Snapshot, Click, Type, Scroll, Move, Shortcut, Wait, Scrape and Notification. A tool here is a pre-built capability that the server offers to an agent driven by a language model. The marketplace listing describes the toolset as covering application control, mouse and keyboard input, scrolling, shell commands and desktop state capture. Leila can copy the eleven names as written and count them against her handout to confirm that none is missing.